**What a user sees after a gateway's `402`**

If an LLM gateway's spend limit message turns up in the Claude tab inside a **Something went wrong** card with a **Try again** button, the device is running a Claude Desktop version earlier than 4.4212.0. From 4.4212.0 on, the Claude tab handles a `402` the way the Code tab does: it shows the app's explanation with the gateway's message underneath, in a card titled **Billing issue**.